**My agent only needs a shell and file reading. Must I disable the other built-in tools one by one?**

There's a shorter way in Claude Managed Agents: turn the default off, then opt in per tool. Set `enabled` to `false` in the `default_config` of `agent_toolset_20260401`, the prebuilt toolset, and list the tools you want in `configs` with `enabled: true`. A bare toolset entry enables all eight tools, whereas this one enables only `bash` and `read`:

```json
{
  "tools": [
    {
      "type": "agent_toolset_20260401",
      "default_config": { "enabled": false, "permission_policy": { "type": "auto" } },
      "configs": [
        { "name": "bash", "enabled": true },
        { "name": "read", "enabled": true }
      ]
    }
  ]
}
```

The `default_config` here also sets the `auto` permission policy, under which the server evaluates each call.